**Q: Am I right that the detailed per-task checks in the eval-audit-and-sweep skill apply only to a sample, not to the whole task set?**

Yes. In Tier 2 of the task audit, the eval-audit-and-sweep skill from Anthropic's "Picking the Right Model" workshop has Claude draw roughly twenty to fifty tasks and apply the per-task checks to that sample rather than the full set. The sample is stratified across category or difficulty labels if those exist, and drawn uniformly at random otherwise. Claude is also told to recommend that the user read a handful of tasks personally, because a second pair of human eyes on the raw tasks catches things that no checklist does.